**Q: I'm sure Claude Code used to let Claude write to files in my repo through a `/net` path. Now it gets blocked. Am I misremembering?**

Your memory is probably right. Before Claude Code v2.1.217, the worktree-isolation guard, which checks that writes and commands don't reach the shared (main) checkout, compared path text only. Addressing a file inside the checkout through a UNC path such as `\\server\share\file` or a `/net` automount path wasn't blocked on those versions. From v2.1.217, the guard blocks these network-shaped spellings while the session's checkout is on a local disk, because it can't verify where they lead. Claude usually recovers by retrying with the file's local path.